**Briefing: the math mapping for `differentiation.json`**

In Anthropic's `k12-lesson-differentiation` skill, `differentiation.json` is the file into which the content of the teacher plan and the three tiered worksheets is written. The math reference fixes what several of its `shared` fields must hold.

**Subject and standard.** `shared.subject` is set to `"Mathematics"`. The fields `shared.standard_code` and `shared.standard_text` hold the CCSS-M (Common Core State Standards for Mathematics) standard, copied verbatim.

**Context.** `shared.anchor_task` holds the shared problem context, or hook.

**Problems.** The keys `shared.t1` to `tN` contain the core problem set, which all tiers share, with a single task under each key. A task is faceted, meaning it has one side for the teacher and one for the student:

```
{teacher: "the difficulty and what to watch for, as a plain sentence", student: <the problem>}
```

**Page limits.** The teacher document is the differentiation plan, with a maximum of 3 pages. Each of the worksheets has a maximum of 2 pages.

**Copyright.** Teachers may be working from Illustrative Mathematics (IM), a curriculum the skill tells Claude to look for at the outset. Claude is instructed not to reproduce IM student-facing text word for word. Problem contexts, activity narratives and cool-down prompts taken from IM materials have to be rewritten as original content. The two kinds of text are therefore handled in opposite ways: the standard is quoted exactly, and IM's student-facing wording is rewritten.